A finance analyst must forecast the cost of a hosted agent that her company plans to keep busy for about ten hours. She needs to know what is metered before she can build the spreadsheet.

Claude Managed Agents is priced on consumption, and the bill has two parts. Standard Claude Platform token rates apply, and on top of them there is a charge of $0.08 per session-hour for active runtime. For ten session-hours of active runtime, the second part comes to $0.80, with the token charges added to that. Her spreadsheet therefore needs one line for tokens and one for active session-hours. Anthropic directs customers to its docs for full pricing details.